# Reference card: the IDs that appear in a CMEK configuration

Setting up customer-managed encryption keys (CMEK), where your key wraps the data keys Anthropic uses to encrypt stored data, involves several identifiers that are easy to mix up.

**Anthropic organization ID.** This value binds a key to your organization. Depending on the key management service (KMS), you place it in a key policy condition, a label or a tag. Leave it off and the key fails Anthropic's check when you click **Verify**, or **Add** if you are on Claude Enterprise. When two or more organizations on Claude Platform or Claude Enterprise share one key, that key carries the ID of each organization.

**AWS account.** On Claude Platform on AWS, the key policy names your AWS account instead of your organization ID.

**Workspace ID.** This is the identifier that starts with `wrkspc_`. It is not the value that an AWS KMS key policy uses to name a workspace.

**Compartment ID.** Anthropic assigns each workspace a UUID for encryption, and that UUID is the compartment ID. An AWS KMS key policy can name workspaces by these IDs.

Workspace-level identifiers matter because of how keys are scoped. On Claude Platform, Claude Platform on AWS and Claude Models on Google Cloud (Anthropic managed), a key protects a workspace, and a single key can serve several of them. Which data the key covers differs by product. A team that uses one AWS KMS key for three workspaces and wants the policy to name them would list three compartment IDs, not three `wrkspc_` values.